Every Monday, an unattended job at a warehouse-robotics firm is supposed to promote that week's on-call engineer to admin of the Claude Console organization. The job authenticates with an access token from a federation rule with the `org:admin` scope, and the promotion fails with a 400.

That kind of token can't manage admins through the Admin API. An automated job that has to manage admins is one of two cases for the exception for API keys; the other is a tool that can't send an access token. An organization admin grants it by turning on **Allow API keys to perform sensitive actions**. If the job then uses a personal key or service account key, the linked account must also be an admin.

The exception has a cost: anyone who finds a leaked key can perform these sensitive actions, such as changing roles or inviting people, too.